Two entries for the same blueprint tool are now on record at an architecture studio: the old secret that someone pasted in months ago, and the new one that lets the drafting agent obtain its own token. The developer intends to archive the old entry.

When a `wag` credential for a workload authorization grant (beta, self-hosted Claude Managed Agents) replaces another vault credential, cleanup has two parts. Once nothing uses the earlier secret, the developer revokes it at the place where it was issued. The developer then deletes the old credential. Deleting is the right action because archiving can leave a secret stored.

This applies to the credential being replaced. The `wag` credential and its vault stay in place, because removing either makes running sessions call the MCP server with another credential or none.